Values that begin with `anthropic:unknown` appear in `tags.claude_apps`, which carries chat and session tags, when a member's Claude app sends a value matching none of the tag's values. In Claude Platform's Usage and Cost Analytics API (beta, header `analytics-usage-cost-2026-08-24`), a follow-up request shows who to ask for the right value. Filter by the text that the row shows, and group by `actor` in place of the tag.